# Message threads do not copy the values passed to them

A message thread (beta) in the Anthropic Go SDK holds on to the slices, maps and pointers it receives without copying them. Editing one of those values afterward can change later requests, and that includes automatic resumes of turns that stopped early. Give every user a separate thread and separate values. Both `Fork` and `NewToolRunner` share the thread's `MCPServers` slice.